**Server-side fallback does not rule out streamed output**

Server-side fallback is the Claude API's way of letting another model take over a response on the server, as part of refusal handling. It can be combined with streaming. An application may put text on screen as it streams in, and that remains possible when a second model takes over during the response. Claude Platform illustrates the combination in "Streaming a response with server-side fallback," an example that pairs a sample with its result.